Lars looks after audiovisual systems at a university, and his booking tool must fetch the dial string, passcode included, for a Zoom webinar. He searches the 30 APIs of the general webinar write permission and finds nothing that returns it.

That call sits under its own pair of scopes, the named permissions a Zoom app requests through OAuth. The classic scopes reference in the partner-built Zoom plugin, in Anthropic's knowledge-work-plugins repository, lists `webinar:write:sip_dialing` and `webinar:write:admin:sip_dialing`. Both carry the description "Get CRC dial string with passcode", and each is associated with exactly one API, Get a webinar SIP URI with passcode.

Both names contain `write` even though the API is a Get call. In the admin form, `admin` comes between `write` and `sip_dialing`, which is the order Lars needs to copy when he adds the scope to his tool.